**How to get access to MCP tunnels**

An MCP tunnel lets Claude reach a Model Context Protocol (MCP) server that runs in your private network. Getting access depends on which Anthropic product you use, so settle that first.

**Step 1: Identify who or what will use the server.** The choice is between Claude Platform and Claude Enterprise, and it follows from where the server is needed. Apps and agents that you build with the Messages API or Claude Managed Agents belong to Claude Platform. Members of your organization who work in claude.ai belong to Claude Enterprise.

**Step 2: Follow the access route for that product.**

- On Claude Platform, MCP tunnels are in research preview. Request access to the research preview before you use them.
- On Claude Enterprise, MCP tunnels are available. Ask your Anthropic account team for access.

**Step 3: Repeat for the second product if you need it.** Access and tunnels are handled per product. When one private MCP server has to serve both a Messages API application and colleagues in claude.ai, you obtain access for Claude Platform and for Claude Enterprise, and you set up a tunnel for each. In practice that means one research preview request, one conversation with your account team, and two tunnels that lead to the same server.